**No more ferrying content between tools by hand**

Every time Marcus, a product manager, prepares a competitor review with Claude, he exports frames from his design tool, copies text out of shared documents, and afterwards pastes the results onto a whiteboard himself. He also wants to stay in charge of what Claude can reach.

Connectors in Claude Cowork address this. A connector links Claude to one of the tools a person already uses, and Claude is more powerful when it works directly with those systems. Marcus adds a connector for each tool he wants Claude to use. For a competitive design teardown, those could be Figma for his team's frames, Miro for the workshop board and, optionally, Google Drive for documents. Permissions and access remain under his control as the user.